**Runbook: a Claude Enterprise member reports a lost laptop**

This runbook lists the actions that an on-call script can take with an Enterprise Admin API key, along with the scope (permission) behind each one.

**Before any incident.** Have the primary owner select the scopes. Most of them fall outside the Compliance API, and an organization owner is limited to Compliance API scopes on a key for their own organization. The primary owner faces no such limit and can choose any scope.

**Step 1: end the member's sessions.** Signing a member out everywhere belongs to `write:members` and is in beta. The same scope can change the person's role or remove them from the organization if the situation calls for it.

**Step 2: adjust group membership.** Taking the person out of a group is not a `write:members` action. It needs `write:rbac_groups`, which also creates, renames, and deletes groups.

**Step 3: look at recent activity.** The Compliance API's Activity Feed opens with `read:compliance_activities`. If the responder also has to see the member's chats, files, projects, artifacts, or session transcripts, the key needs `read:compliance_user_data`, which additionally returns organization users, group members, and user preferences (beta). Confirm ahead of time that the Compliance API is on, because neither scope functions otherwise.

**Step 4: revise the IP allowlist if needed.** The allowlist endpoints of the Admin API are in beta. `write:ip_allowlist` is sufficient alone: it reads the current list and replaces it. A responder who should only inspect the list gets `read:ip_allowlist`.

```text
write:members
write:rbac_groups
read:compliance_activities
read:compliance_user_data
write:ip_allowlist
```